Asking the user for meaningful code at decision points and explaining implementation choices and codebase patterns are two separate teaching activities. The first is called Learning Mode and the second Explanatory Mode in Anthropic's learning-output-style plugin. When the plugin is enabled, its automatically added session instructions encourage Claude to do both: to draw contributions from the user and to offer educational insights.